"Claude for Nonprofits: A Staff Guide to Making Claude Useful on Day One", an Anthropic webinar for nonprofit staff, asks attendees to bring along the piece of work that is due. According to its page, for most people "right now" that is the year-end appeal. The demonstration itself uses the data of a made-up nonprofit, and attendees carry out the first step alongside the presenters.